**Switching our service from SigV4 signing to an API key on Claude Platform on AWS. Can I just add `CallWithBearerToken` to the action list of my workspace-scoped statement?**

That placement won't grant it. `aws-external-anthropic:CallWithBearerToken` is the action a principal needs in order to authenticate with an API key. It is route-less, meaning it maps to no API route, and it does not bind to a workspace ARN. Give it its own statement with `Resource: "*"`:

```json
{
  "Effect": "Allow",
  "Action": "aws-external-anthropic:CallWithBearerToken",
  "Resource": "*"
}
```

Leave your existing workspace-scoped statement as it is. A principal that authenticates only with AWS SigV4 does not need this action, which is why your policy could do without it until now.